A Linked billing integration, which lets customers pay for a product's Claude usage through their own Claude organization, is built in three stages under Claude Platform OAuth (beta). The developer sets up the OAuth app, links and bills a test customer, and then tests and publishes the app. Only the app's test users can link it until it is live, so the developer first adds the test customer's approver as a test user.